`sso_login_succeeded`, `magic_link_login_succeeded`, `social_login_succeeded`, and `user_logged_out` are the sign-in and sign-out types that the Compliance API Activity Feed copies from the parent organization's record to linked organizations. The copies go to the organizations the member belongs to. Two failed sign-in types, `sso_login_failed` and `magic_link_login_failed`, are copied as well, and their copies go to the organizations of the member who has that email address.